**Q: What are my options for scoring prompt outputs? And can any of them tell me which of two versions is better?**

Claude Academy's Claude with Amazon Bedrock course lists three main approaches to grading model outputs in a prompt evaluation:

- **Code graders** evaluate outputs programmatically, using custom logic that you write.
- **Model graders** use another AI model to assess the quality of the output.
- **Human graders** are people who manually review outputs and score them.

For your second question, look at the last two. Model graders and human graders can also compare two versions, in addition to scoring an individual output. Each type returns measurable feedback about output quality, typically a number from 1 (poor) to 10 (high quality).